`managed-agents-2026-04-01` is the beta header for Claude Managed Agents, the product that contains multiagent orchestration, where one agent coordinates others within a session. The feature has beta availability on four platforms: the Claude API, Amazon Bedrock, Claude Platform on AWS, and Claude Models on Google Cloud (Anthropic managed). Bedrock carries a restriction: an agent's `multiagent` block there takes only the `coordinator` type, so the `multiagent_20261001` type is unavailable, and advisor models are unavailable too.